Sometimes a stored Claude Code managed settings document can, for the moment, be neither read nor replaced. A Claude Enterprise organization in that position has two routes: asking support for help, or, when the settings are not needed anymore, clearing the default or deleting the group's settings. The beta endpoint `GET /v1/organizations/claude_code/managed_settings/rbac_group_default` reports this condition with status 400 and `error.details.error_code` set to `cmek_feature_unsupported`.